Only the largest print shops on a proofreading service want their Claude usage on their own Anthropic bill. Everyone else stays on a flat subscription. The developer would like to leave the subscription code path alone and wonders whether all traffic has to opt in to something new.

It doesn't. Linked billing, the beta Claude Platform OAuth feature that bills Claude API requests to a linked customer's Claude organization, ties its beta header to one field. A request that sends `billing_policy` must include the header `user-profiles-billing-2026-10-01`. A request without `billing_policy` doesn't need it. The developer therefore adds the header in the same function that adds the field, and the subscription requests go out unchanged. The rule depends on the field's presence rather than on the model, because the beta covers every model.